**Our backend is Go. When a Claude Managed Agents session makes a custom tool call, what runs my function, and who decides the next step?**

The session tool runner runs your function. The Go SDK has one, as do the Python and TypeScript SDKs, and its job is to run your tools for a session's custom tool calls. The agent loop belongs to the Managed Agents session itself, so the session tool runner does not drive it. This differs from the tool runner used with the Messages API, which handles the agentic loop for you inside the SDK.

Tool runner support for Managed Agents is in beta for all models, and it is listed for the Claude API and Claude Platform on AWS only.